Grace does QA for a team where both VS Code and an in-house Agent SDK application keep reporting `Claude Code process exited with code 1` on one project. She needs the underlying reason, not just the number.

This error comes from the launching program and means the `claude` process exited with a non-zero code. The quickest check is to open a terminal in the same project and run Claude Code directly, because the failure usually reproduces there with its real message. A second command checks the installation and configuration:

```bash
claude
claude doctor
```

In VS Code, Grace can also follow the **Show logs** link displayed with the error (**View output logs** before extension v2.1.334). For the Agent SDK application, the developers should catch the error around their message loop.